**I'm reading an agent with the `anthropic_beta_bedrock_agent` Terraform data source. What does the `except` block under `server_tool_results` tell me?**

It lists exclusions. In the Anthropic Terraform provider, which is in public beta, this data source describes a Managed Agents agent on Amazon Bedrock. Its `server_tool_results` setting controls which of the `web_search` and `web_fetch` tools' results contribute URLs that may be fetched. The read-only block `tools.agent_toolset_20260401.configs.web_fetch.url_sources.server_tool_results.except` contains a `tools` list, and the tools named there are the ones whose results do not contribute URLs. That list has between 1 and 128 entries, and every entry has a different name. An empty list is rejected, so a configuration that leaves out no tool's results uses "all" instead.